A marketing-copy service shows each customer how many tokens their requests used. Its tracking code adds up every token count that it sees near the end of a streamed Claude response, and the developer wants to confirm that the totals can't come out inflated.

They can. In a Claude Messages API stream (`"stream": true`), `message_delta` events report top-level changes to the final `Message`, and a stream contains one or more of them. The token counts in the `usage` field of `message_delta` are cumulative. Each count is a running total and not an increment since the previous event.

Summing across several `message_delta` events would count the same tokens more than once. The service should overwrite its stored count with each new value, so that it keeps the latest one when the final `message_stop` event arrives.